**My students write by hand, so I'm curious: where do the fill-in-the-blank sentence starters for science explanations live in the differentiation skill's output, and what form do they take?**

They live in `shared.sentence_frames`. The science mapping of the `k12-lesson-differentiation` skill, in Anthropic's anthropics/k12-teacher-skills repository, says this field of `differentiation.json` holds CER frames, meaning sentence supports for Claim, Evidence and Reasoning. The frames are written as plain text with blanks sized for handwriting, and they are placed with the task's writing space. The skill's science worksheet template shows one such support: "I claim ____. My evidence is ____. This supports my claim because ____."